Four `data.type` values in Claude Managed Agents webhooks describe a session's lifecycle. A webhook is a signed POST that Anthropic sends to your HTTPS endpoint when a resource changes state.

- `session.status_run_started` fires when agent execution kicks off, on every transition to `running`.
- `session.status_rescheduled` fires when a transient error occurred and the session is retrying automatically.
- `session.updated` fires when session properties such as name or configuration changed.
- `session.outcome_evaluation_ended` fires when the outcome grader finished one iteration.

These names belong to the webhook namespace, which is separate from the SSE event types on a session's stream.